**Unexpected full-conversation request in my logs from the thread helper**

*Using the SDK thread helper with Claude message threads. After a 404, I saw a big create request I never wrote, minus my older cache markers. Bug?*

That is the helper recovering. On message threads (Claude API, beta), `thread_not_found` means the API can't continue the thread. The SDK thread helper responds by sending the replay once by itself: the full conversation in a new create request. It leaves out the `cache_control` breakpoints of earlier turns when it does so.

The automatic replay can include a response that stopped with `schema_enforcement_failed`, meaning output that didn't match your schema, and a replay should leave that response out. If the helper's params end with that `assistant` message, remove it from `messages` before you create the new thread.